The `ask` outcome on a Claude Managed Agents (beta) custom tool call means a decision is needed before anything executes. When `evaluated_permission` is `ask`, the application sends a `user.tool_confirmation` event with `result` set to `"allow"` or `"deny"`, and it runs the tool only after an approval. This Python SDK call approves one, with the call's event ID in `tool_use_id`:

```python
client.beta.sessions.events.send(
    "sesn_011CZkZAtmR3yMPDzynEDxu7",
    events=[
        {
            "type": "user.tool_confirmation",
            "tool_use_id": "sevt_011CZkZbMpR8aS3Wtv5Yq2Ln",
            "result": "allow",
        },
    ],
)
```

The application then runs the custom tool and sends its result.